**Collecting one person's sessions**

Gathering the sessions that belong to a single member takes two techniques in the Claude Compliance API. Remote sessions can be requested already narrowed, using `user_ids[]` for the person and `organization_ids[]` for the organization. Neither filter exists on the local session list, so the caller retrieves local sessions and works out the owner of each afterward. The field that identifies the person on a local session object is `user.id`.